Finishing the Claude Console form for a new app for signing in with Claude, which is in beta, takes one click for a public client (**Create**) and two for a confidential client (**Continue**, followed by **Skip for now**, with client authentication configured later). Ahead of those clicks, both types have the same obligation. The person creating the app selects a checkbox to accept, for the organization, the Linked Identity Terms.